A Claude Code sign-in to an Enterprise Admin Console organization lasts up to about a month. Once it ends, Claude Code prints a message that begins `Claude Code didn't start because your organization sign-in has ended` and exits. It repeats this at every later start until the developer signs in to the organization again, switches to their own account, or signs out. If the computer's managed settings set `enforceAnthropicSignIn`, a key that lets cloud provider or gateway sessions start only for signed-in developers, the message names only signing in to the organization again.